`.content_type(...)` sets the media type of an `Upload`, the value that the Anthropic Rust SDK sends to the Files API. It is chained onto the `Upload` once that value has been built, and it takes the media type as a string. For a PDF the string is `"application/pdf"`.

```rust
let upload = Upload::from_path("report.pdf").await?.content_type("application/pdf");
```

With `Upload::from_path`, the call comes after `.await?`. An upload created from memory with `Upload::from_bytes(bytes, "report.pdf")` gets its media type through this method too.